Two siblings each own a business. Dev sells used camera lenses and answers customers in two clipped sentences. His sister Priya runs a dog-grooming studio and writes long, friendly emails full of exclamation marks and dashes. Both want help with customer replies, and neither wants to sound like the other.

The ticket-deflector skill in Anthropic's small-business plugin handles this by telling Claude to read `../../../shared/voice-profile.md` first and then draft in the owner's actual register, meaning the tone and style that owner really uses. For someone like Dev, who is short and direct, the instruction is a short, direct draft. For someone like Priya, who is warm and chatty, the draft carries warmth and keeps her punctuation quirks. The skill's gotchas file gives the reason: replies should sound like the owner wrote them, since a generic draft gets rewritten from scratch.